A Go service that relies on the default AWS credential provider chain can reach Claude on an Amazon Bedrock (`bedrock-runtime`) global endpoint without passing keys in code. It imports `github.com/anthropics/anthropic-sdk-go` plus `github.com/anthropics/anthropic-sdk-go/bedrock` and `context`, then sends the request with `client.Messages.New`.

```go
client := anthropic.NewClient(bedrock.WithLoadDefaultConfig(context.Background()))

message, _ := client.Messages.New(context.Background(), anthropic.MessageNewParams{
	Model:     "global.anthropic.claude-opus-4-6-v1",
	MaxTokens: 256,
	Messages: []anthropic.MessageParam{
		anthropic.NewUserMessage(anthropic.NewTextBlock("Name three rivers.")),
	},
})
```

The option that applies the credential chain is `bedrock.WithLoadDefaultConfig`. Keep the SDK pinned to a version that predates API version `2026-10-21`, since sending that version to a model numbered 4.6 or lower can produce a 400 error on Bedrock.